# Onboarding checklist: a saved local environment in the Claude Desktop Code tab

This checklist is for a developer setting up Claude Code in the Claude Desktop app, in the current layout, with a saved environment: a reusable entry recording where Claude runs.

- [ ] **Create the entry.** At the bottom of the environment selector's menu, select **New environment**. If the prompt box is in the middle of the window, find it in the folder menu's **Environments** submenu. In **Runs on**, pick **Your computer**, or the **Local** tab if tabs appear. **SSH** and **Cloud** are the alternatives, and SSH also asks for a connection and a remote folder. Finish with **Create environment** or **Add environment**.
- [ ] **Add project variables.** Under **Environment variables**, write one `KEY=value` on each line, then save with **Create environment** or **Save**. Only sessions started from this environment get them. Desktop's own value can override yours for variables it sets, including `ANTHROPIC_BASE_URL` and `API_TIMEOUT_MS`.
- [ ] **Set `CLAUDE_CONFIG_DIR` and `CLAUDE_CODE_TMPDIR` elsewhere.** Use your shell profile on macOS or Linux, user or system environment variables on Windows, or the local environment editor if you can open it. Then quit and reopen Desktop.
- [ ] **Configure MCP server variables separately.** For a server listed in `claude_desktop_config.json`, close Desktop first, edit that server's `env` block, and relaunch.
- [ ] **Start working.** Selecting the entry begins a session from it.
- [ ] **Maintain it.** The gear icon shown on hover opens **Edit environment**, where **Delete environment** removes a local or SSH entry. A cloud environment is archived instead.